**Fixing a Sign in with Claude algorithm mismatch: change my side or Anthropic's?**

*The `alg` in my ID token's header differs from what my login service expects. I see several possible fixes. How do I choose?*

Sign in with Claude (beta) offers three approaches. Go through them in order and take the first that fits:

1. **Set your library or service to ES256.** This fits when it expects RS256 but is able to verify ES256.
2. **Switch your app to RS256** in the Claude Console. This fits when your library or service can't verify ES256.
3. **Verify the signature yourself.** This fits when no library selects the signing key for you.

The same ordered list applies if you have no library at all. So the first thing to find out is whether your service can verify ES256.